**Waiting for an MCP task's result in the terminal**

If you want Claude to wait on MCP tasks specifically (long-running jobs that a Model Context Protocol server runs) in an interactive Claude Code terminal session, two caveats come with the setting. You lose the result if you exit or background the session before the call ends. Also, with automatic backgrounding on, the call becomes a background task after a default of two minutes. The variable is `CLAUDE_CODE_DISABLE_MCP_TASK_BACKGROUND`, set to `1`, for example in `settings.json`:

```json
{"env": {"CLAUDE_CODE_DISABLE_MCP_TASK_BACKGROUND": "1"}}
```